# Pull request description: replace the shared "no thinking" preset with per-model settings

**Problem.** Our Claude API client applied one preset to every model to switch thinking off. The preset merged optional fields into the `thinking` object and let callers pass any effort level. It produced three kinds of 400 `invalid_request_error`.

**Change 1: `thinking` now holds only `type`.** The merge step copied `display` into requests for Claude Sonnet 5.5, which turns thinking off with `"between_tools"`. That combination fails, since `"between_tools"` has to be sent alone, exactly as `"disabled"` does. Dropping everything except `type` clears the "Extra inputs are not permitted" error. Claude Sonnet 5.5 now gets:

```json
{"model": "claude-sonnet-5-5", "thinking": {"type": "between_tools"}}
```

Claude Haiku 5.5 and Claude Opus 5 use the other value:

```json
{"model": "claude-haiku-5-5", "thinking": {"type": "disabled"}}
```

**Change 2: effort is capped at `high` in these presets.** Claude Opus 5, Claude Sonnet 5.5 and Claude Haiku 5.5 do not support `xhigh` or `max` with thinking off. Callers who passed them received:

```text
output_config.effort '{level}' is not supported when thinking is disabled on this model. Use effort 'high' or below, or enable thinking.
```

Callers who need those levels are now routed to adaptive thinking, `{"type": "adaptive"}`.

**Change 3: Claude Mythos Preview has no "off" preset.** That model always thinks, and it answers type `"disabled"` with a 400. Its entry leaves out `thinking` and lowers `output_config.effort`. The entry is named "reduced effort" so that nobody takes it for a setting without thinking.

**For reviewers.** Please confirm that no remaining code path adds `budget_tokens` or `block_binding` to a thinking-off object, because those fields fail the same way `display` did.